**Properties** and **Scenes** are controls in Claude Science's protein viewer, reached by opening a protein in a Claude chat on a computer. **Properties** changes the style or color of the protein's chains. **Scenes**, followed by **Save scene**, stores the current view so the user can come back to it while exploring. Scenes are temporary, and reloading the page loses them.